An instructor might set an assignment that needs several AI interactions spread over time, show students how the instructor personally collaborates with AI, or urge students to record how their interactions evolve. Each of these moves comes from the Description-Discernment loop lesson in the Teaching AI Fluency course on Claude Academy. Together they are the three strategies offered there for teaching cognitive environment building.